**`stop_reason: "tool_use"` with an unfinished server call**

When a Claude Messages API response has `stop_reason` `tool_use` and also a `server_tool_use` or `mcp_tool_use` block with no result, answer its `tool_use` blocks in one `user` message, as usual. With async tools, the first result of a call can be a running result (`status: "running"`), and late results of earlier async calls can share the message. Here, `toolu_02` starts running while the earlier call `toolu_01` gets its outcome:

```json
{
  "role": "user",
  "content": [
    { "type": "tool_result", "tool_use_id": "toolu_02", "status": "running", "content": "Job 13 started" },
    { "type": "tool_result", "tool_use_id": "toolu_01", "content": "Job 12: 227 passed, 1 failed: test_login" }
  ]
}
```